A developer maintains an agent that migrates a legacy billing codebase. Most turns are routine edits and test runs, but a few times per job the agent must make a real design decision, and that is where it goes wrong.

This shape matches the advisor strategy on Claude Platform. A smaller model, called the executor, runs the loop and does the ordinary turns. When it needs help, it escalates on demand to a frontier model, the advisor, which is consulted for plans and corrections. The strategy suits serial work that is hard in spots, such as a coding agent's many turns between a few real decisions.

Spending on the frontier model scales with how often the executor gets stuck. The developer enables the strategy by adding the advisor tool, a beta feature, to the request, and should compare the result with the executor alone at higher effort.